Zero data retention (ZDR) requests are reviewed and applied by Anthropic on a per-organization basis. ZDR is the arrangement, available to some Claude Platform and Claude Code for Enterprise customers, under which Anthropic does not store inputs or outputs except to comply with law or combat misuse or harm. Because each organization is handled individually, a customer that has multiple organizations should make sure Anthropic's Sales Team knows about them.